**Stray environment credentials when `X-Api-Key` is set by hand**

*Our build machines export `ANTHROPIC_API_KEY`. If my C# and Go services set `X-Api-Key` manually for the gateway, the environment variable is ignored, right?*

Not unless you stop it. In the Anthropic C# and Go SDKs for Claude API version `2026-10-21`, a credential found in the environment can go out alongside your hand-set header.

In C#, set `ApiKey` and `AuthToken` to `null` next to `ExtraHeaders`. That covers both `ANTHROPIC_API_KEY` and `ANTHROPIC_AUTH_TOKEN`:

```csharp
AnthropicClient client = new(
    new ClientOptions
    {
        ApiKey = null,
        AuthToken = null,
        ExtraHeaders = new Dictionary<string, string> { ["X-Api-Key"] = apiKey },
    }
);
```

In Go, `option.WithHeaderDel("Authorization")` keeps a key from `ANTHROPIC_API_KEY` off the request:

```go
client := anthropic.NewClient(
	option.WithHeader("X-Api-Key", apiKey),
	option.WithHeaderDel("Authorization"),
)
```